After deploying managed settings such as `"allowedProviders": ["anthropic"]` for a HIPAA-ready organization, an administrator needs evidence that Claude Code picked them up. That evidence is the text `Anthropic API (managed allowedProviders)` on the `Allowed providers` line, together with `Enterprise managed settings` on the `Setting sources` line, where a parenthesized origin like `(file)` follows it. Both lines come from the `/status` command. To see them, start Claude Code with `claude` on a computer carrying the settings, log in using a Claude Enterprise account, and type `/status` at the prompt.